**Q: Our Mac users get `AADSTS900971` when they sign in to the local Microsoft 365 connector in Claude Desktop on 3P. What did we miss?**

You missed the macOS broker redirect URI. `AADSTS900971` ("no reply address provided") appears when that URI isn't registered on the local-mode app, meaning the Entra app registration dedicated to the local connector. Register this value on that app:

```
msauth.com.anthropic.claudefordesktop://auth
```

After you save, the portal lists it under the **iOS / macOS** section, so look for it there when you verify the change. Don't confuse it with `msauth.com.anthropic.claudefordesktop.helper://auth`. Claude Desktop doesn't use that one, and you should remove it if it's listed.